**An annotated tour of the "C&D Received — Triage" memo**

In Step 6 of receive mode, the `/ip-legal:cease-desist` skill from Anthropic's claude-for-legal ip-legal plugin writes up its analysis of an incoming cease-and-desist (C&D) letter as a memo.

*Location.* The file is saved at the path below, or at practice level if matter workspaces are off.

```
<matter-folder>/cease-desist/inbound/<slug>/triage.md
```

*Top matter.* A work-product header comes first, and it differs by role according to the plugin config. A privilege inheritance block follows, and then the title.

*Banner.* Under the title sits a notice beginning "READ FOR TRIAGE, NOT OPINION." It describes the memo as an intake scan and options analysis, not a legal merit opinion. It also says that every cited statute, rule or case is flagged for verification by a subject-matter expert (SME), and that every merit call belongs to counsel.

*Body.* The headings run in this order: the assertion, rights validity, legal basis cited, plausibility assessment, our exposure, options, deadlines and immediate actions.

*Rating.* The exposure part ends with a rating on a four-value scale, meant for routing rather than as an opinion on the merits:

```markdown
**Triage rating:** [substantial / debatable / weak / frivolous] — *structured read for routing, not a merit opinion; `[SME VERIFY]`*
```

*Options.* The template has six headings: A, comply quickly; B, negotiate; C, respond firmly; D, ignore and preserve; E, pre-empt with a declaratory judgment (DJ) action; and F, file to cancel or invalidate. One option is then recommended with two sentences of rationale:

```markdown
**Recommendation:** [A/B/C/D/E/F] — [two sentences why] — `[SME VERIFY: counsel to confirm before executing]`
```